Recovery code written for Claude 4.5 or earlier models needs one change when an application moves to Claude 4.6 or later. The older approach to a broken Messages API stream starts a new assistant message with the partial response so that the model picks up from it. On Claude 4.6 and later, that saved text goes into a user message instead, accompanied by an instruction to continue from the stopping point. The part that changes is step 2 of capture-and-resume, constructing the continuation request. Neither form suits structured outputs or strict tools, whose interrupted streams are discarded and requested again.